`cacheReadInputTokens` is one of two usage fields that the Anthropic PHP SDK exposes for checking Claude prompt caching, and its partner is `cacheCreationInputTokens`. Both sit on the `usage` property of the message returned by `$client->messages->create(...)`. After a request that carries a `cacheControl` marker, reading the pair verifies whether the cache is being hit.

```php
$usage = $message->usage;
echo "Read: {$usage->cacheReadInputTokens}\n";
echo "Created: {$usage->cacheCreationInputTokens}\n";
```